Over two years, a charity's fundraising officer, Gwen, has added ad set after ad set on Facebook and Instagram. She now suspects that several of them chase the same supporters and end up competing with each other.

Meta Ads Skills by PaidSync.ai, a plugin on the Claude marketplace, has a skill for this question: `meta-audience-overlap`. It finds Meta ad sets that aim at the same people. The method is a comparison of each active ad set's targeting: locations, ages, custom and lookalike audiences, exclusions and interests. Where two ad sets compete in the same auction, the skill flags the pair. That gives Gwen specific pairs to look at instead of a hunch. The comparison covers active ad sets, and she can work from Ads Manager exports or live through the plugin's PaidSync connector.